**Q: Routine classification calls are slower and pricier than I'd like. Is switching to another Claude model my only option?**

You can stay on the same model and adjust effort. Effort controls how many tokens Claude spends on a response, so it trades depth for speed and cost with one model.

It also changes how readily and how deeply Claude thinks before answering, and all thinking is billed as output tokens whether or not you see it. Lower effort when routine requests cost too much or take too long, and raise it when answers to hard questions are shallow.

A few models let you turn thinking off in the Messages API, but lower effort is the better first step. In Managed Agents, you set effort on the agent's model.